A furniture importer has settled on Claude Fable 5.1 for an agent that tracks containers on port authority websites. Purchasing has settled on Microsoft Foundry. When the developer checks the Azure-hosted option, the model is nowhere to be found for this feature.

Microsoft Foundry comes in two forms with separate lists for the beta browser and computer use SDK toolsets (Python and TypeScript, Messages API). Foundry hosted on Azure lists no Claude Fable model, no Claude Mythos model and not Claude Opus 5.6. Foundry hosted on Anthropic has the same 14 models as the Claude API, which include Claude Opus 5.6, Claude Fable 5.2, 5.1 and 5, and Claude Mythos 5.2, 5.1 and 5.

To keep Claude Fable 5.1, the importer uses Foundry hosted on Anthropic. Staying on Azure hosting means choosing a listed model such as Claude Opus 5.5.